**The `too_many_unlisted_tag_values` error**

`too_many_unlisted_tag_values` is an HTTP 400 error code from Update Project Tags in Claude's Admin API, which is in beta for eligible Claude Enterprise organizations. It means that a tag key accepting any value has reached its limit of different values that aren't on its list. There are three fixes: use a value the key has had before, use another tag key, or have an owner switch the key to a list in claude.ai's settings and add the value to the list.